**Q:** I'm new to LlamaIndex and working through the Claude Cookbook's "Multi-document agents" notebook in Python. My query returns some object. Where's the actual answer text?

**A:** It's in the `.response` attribute of whatever `query_engine.query(...)` returns. That tutorial, published March 2, 2024, builds one ReAct agent (an agent that alternates reasoning with tool calls) per city document, and displays each final answer as HTML in 20-pixel type:

```python
from IPython.display import HTML, display

response = query_engine.query("Who and when was Houston founded?")
display(HTML(f'<p style="font-size:20px">{response.response}</p>'))
```

The doubled name is only the variable `response` followed by its attribute `response`. Import both `HTML` and `display` from `IPython.display` before running the last line.